Carlos administers dependencies for a game studio with two agent services, one in Python and one in TypeScript. The team wants a resumed session to hold on to the instructions it started with, without extra configuration, and asks him which package versions to pin.

The behavior they want is system prompt recording in the Claude Agent SDK: Claude Code stores the prompt on a session's first request and reuses it until the session is compacted. Recording an `append` or custom prompt by default requires Claude Code v2.1.265 or later. The TypeScript Agent SDK bundles that from v0.3.265, and the Python Agent SDK from v0.2.153.

Carlos notes two exceptions. Before Claude Code v2.1.268, sessions that don't fetch feature flags rebuilt the prompt on every request. Outside of cloud sessions, bare mode keeps recording off unless `snapshot: true` is set.